**Propagating OpenTelemetry trace context through MCP**

A developer who wants OpenTelemetry trace context to travel with Model Context Protocol (MCP) messages has documented conventions to follow. SEP-414, part of the specification revision dated 2026-07-28, wrote them down and placed the context in the `_meta` field. Three `_meta` key names are covered by those conventions: `baggage`, `tracestate` and `traceparent`.